**Fastest way to stop all model calls from security-guidance? And is there an off switch for the whole plugin that doesn't uninstall it?**

There's an environment variable for each.

`ENABLE_CODE_SECURITY_REVIEW=0` shuts off every model-backed review in Claude Code's security-guidance plugin at once. That covers the end-of-turn diff review and the commit and push review, the two layers that spend model usage. What remains is the per-edit pattern check, a string match that makes no model call and adds no cost.

`SECURITY_GUIDANCE_DISABLE=1` goes further and disables the plugin entirely, pattern check included, while leaving it installed.

Choose the first to stop the usage and keep pattern warnings, and the second to have no checks from the plugin.